**`evals/evals.json` and starting a skill-creator evaluation**

`evals/evals.json` is the file, inside the skill directory, where the skill-creator plugin for Claude Code stores test cases: the prompts, input files and expected behavior. With the plugin installed, you begin an evaluation by asking Claude in plain language, naming an existing skill:

```text
evaluate my summarize-changes skill with skill-creator
```

The plugin then walks you through writing the test cases and runs the evaluation loop.